**Q: None of our code writes to Claude Tag, yet a channel's `UpdatedAt` in my Go service jumped overnight. Who changed a setting?**

Possibly nobody. In the Claude Tag API (beta, Claude Enterprise organizations only), a channel's `updated_at` moves when a setting changes through the API, in claude.ai, or in Slack, so a change made outside your code would explain it. The field can also move for a change that no response shows.

A later timestamp is a reason to read the channel again. It doesn't prove that a setting changed. Fetch the channel with Get Slack Channel and compare its settings with your previous copy.

The field is `UpdatedAt` in Go and C#, and `updatedAt` in Java and PHP.